`TeammateIdle` is the Claude Code hook event for agent teams. It fires when a teammate has finished its turn and is about to go idle. Handlers use it as a quality gate before the teammate stops working, for example by requiring lint checks to pass or by confirming that output files exist. Matchers are not supported for this event, so a `TeammateIdle` hook runs each time any such occurrence happens.